**Where is the Revoke button for a Beta token? I pasted ours into a shared channel by accident, and I can't find it on the MCP tunnel's page.**

There isn't one. On a research preview MCP tunnel in Claude Enterprise, the **Beta token** comes without a **Revoke** action, unlike the tokens listed under **Setup tokens** and **Connect tokens**, which have it in their three-dot menus.

When a Beta token could be exposed, the response is rotation, and it has two parts. An Owner, meaning someone with the Owner or Primary Owner role, rotates the token. That Owner also contacts your organization's Anthropic account team. Expect the rotation to disconnect the tunnel clients that use the token. The tunnel's page is under **Organization settings > Tunnels** in claude.ai.